# Decision guide: revenue figures from MYOB, Zoho Books, PayPal and Square

Money coming in is measured differently by each connector that the business-pulse skill reads. The skill belongs to Anthropic's Small Business plugin, and this guide covers three cases.

**If the ledger is MYOB,** month-to-date revenue and the profit-and-loss (P&L) trend come from `myob_get_profit_loss`. The financial year is resolved first with `myob_get_financial_year_dates`. Money still owed, including overdue amounts, comes from `myob_get_outstanding_customer_balances`. MYOB holds no cash balance, according to the skill, so that line stays as "not available from MYOB".

**If the ledger is Zoho Books,** no P&L report endpoint is exposed. The revenue figure is the summed `total` of the month's invoices, returned with a count by `list_invoices` when it is given `date_start`, `date_end` and `response_option=3`. The pulse must say that this is invoiced revenue rather than a P&L. The same tool gives outstanding receivables as a summed `balance` with `status=unpaid` and `response_option=3`. With `status=overdue`, sorted by `due_date`, it returns invoices carrying `due_days`, `customer_name`, `balance` and `email`, which Claude is told to bucket by due date itself.

**If PayPal or Square is connected,** the figure is settlements, reported under Revenue & Sales. Completed settlements are summed over 7 days and set against the prior 7 days to give a delta. When both are connected, the pulse shows a combined number and one for each source. Failed or pending PayPal transactions over 200 in the business's currency are flagged. The skill uses whichever payment connectors are available among PayPal, Square and Stripe.